Houseplant owners describe a drooping fern to a plant-care chat, and the TypeScript handler does what feels natural: it submits the description, awaits success, and then starts listening. Occasionally the start of the agent's activity is missing.

Claude Managed Agents (beta) calls for stream-first ordering, which means opening the session's Server-Sent Events connection before sending any event. The stream delivers only events that occur after it opens. Below, `openStream` is the app's helper for `GET /v1/sessions/{id}/events/stream`, and `sendMessage` is its helper for posting a `user.message` to `POST /v1/sessions/{id}/events`.

```ts
// Correct - open the stream, then send
const stream = await openStream(sessionId);  // opens SSE connection
await sendMessage(sessionId, text);

// Wrong - events emitted before the stream opens never arrive on it
await sendMessage(sessionId, text);
const stream = await openStream(sessionId);
```

Anything already missed through the wrong order can be read by listing the session's events.